Agent Proxy is Claude Tag's network layer, and a Bundle's domain entries need it to take effect. When Claude's request passes through Agent Proxy, a matching allow entry lets it through and a matching block entry refuses it. A self-hosted environment might bypass Agent Proxy, where an environment is the sandbox that Claude works in. Domain entries can be managed with the Claude Tag API, a beta available to Claude Enterprise organizations only.